# The MCP Tool Annotations Interest Group: purpose and limits

The Model Context Protocol (MCP) community includes an Interest Group devoted to tool annotations. Its initial charter, dated 2026-04-20, gives it the mission of exploring how tool annotations help make agentic systems safe and usable across the MCP ecosystem.

**Why it was formed.** MCP's specification changes through proposals called SEPs. When the group was chartered, six independent SEPs proposed changes to annotations. Each addressed a real problem, but they lacked the coherent, cross-cutting perspective that a dedicated group can supply. The Tool Annotations Interest Group was set up to provide that view.

**What it starts from.** As of the 2026-04-20 charter, the current set of MCP tool annotations has four members:

- `readOnlyHint`
- `destructiveHint`
- `idempotentHint`
- `openWorldHint`

One of the group's jobs is to assess whether these four serve the authors of MCP servers and the authors of MCP clients adequately.

**Where it looks next.** Beyond the existing set, the group studies the long-term future of the annotation model. It explores three possible directions: runtime annotations, meaning annotations that change between invocations; annotations on tool responses; and structural changes to the annotation system itself. In each case the question is whether the addition is worth making to the protocol, and the charter poses it as something to explore, not as a decision already taken.

**What it cannot do.** The group's output is recommendations. It makes no binding decisions, and any change to the MCP specification is made through the SEP process. A recommendation from the group therefore does not alter the protocol by itself.